**Q: How do the Zoom UI Toolkit and the Zoom Video SDK fit together in an app? Which one does what?**

According to the architecture in the partner-built Zoom plugin for Claude, the Zoom Video SDK UI Toolkit runs inside the application's frontend, whether that frontend is written in React, Vue, Angular or vanilla JS. The toolkit supplies five pre-built interface components: the video grid or gallery, the control bar, the chat panel, the participants list and the settings panel. Beneath those components, the Zoom Video SDK serves as the underlying engine. It takes care of WebRTC, media processing and session management. The toolkit therefore provides the interface that participants see, while the Video SDK does the media and session work.